**The two components of the Chatamatic plugin, compared**

The Chatamatic plugin for Claude ships with two components, and its Claude marketplace listing describes them in different terms. One is identified by the address it connects to, and the other by the task it handles.

| Component | What the listing says about it |
|---|---|
| Chatamatic | It connects to mcp.chatamatic.io. |
| comment-to-dm | It is for setting up comment-to-DM and keyword DM campaigns with Chatamatic. |

The Chatamatic component carries the same name as the plugin as a whole, so the word can refer to either one. Its entry is a single statement of the connection to mcp.chatamatic.io.

The comment-to-dm entry is more detailed. It lists the platforms on which campaigns can be set up, which are Instagram, Facebook, WhatsApp, Threads and LinkedIn. It also states the trigger: a campaign responds when someone comments, DMs (sends a direct message) or messages a keyword. To show what an invitation to the audience looks like, the entry quotes "Comment GUIDE and I'll send you…", in which GUIDE is the keyword that a person would type.

What happens after the trigger is stated in the plugin's overall description. A person who comments or messages the keyword is sent the campaign owner's link, freebie or lead magnet by Chatamatic, a lead magnet being something given away free to draw in prospective customers.